**Q: I'm fairly new to React and want to restyle the left panel in the Claude Agent SDK's Simple Chat App demo. I'm guessing that's `ChatList.tsx`, with the conversation area in a separate file?**

Your guess is right. In the `simple-chatapp` directory of anthropics/claude-agent-sdk-demos, the React frontend lives under `client/`. The left sidebar with the chat list is `components/ChatList.tsx`, and the main chat interface is `components/ChatWindow.tsx`. The main app component is `App.tsx`, and the WebSocket hook is kept in `hooks/useWebSocket.ts`. The same directory also has `index.tsx` as the entry point, `index.html` as the HTML template and `globals.css` for Tailwind CSS.